**I lead an engineering group that's changing its processes around AI coding. What should I measure to tell whether the changes are taking hold?**

At Code w/ Claude SF 2026, Fiona Fung, Director of Engineering for Claude Code and Claude Cowork, recommended three numbers. Onboarding ramp time, or how soon an engineer, designer or PM starts being effective, should go down. Pull request (PR) cycle time should also go down, and Claude-assisted commits should go up. She singled out PR cycle time as worth digging into, since it might show where your pipeline is struggling to scale: with so much more code generated, build systems and continuous integration (CI) may struggle to keep up. On the commit number, she warned not to confuse throughput with success.